To check whether a tunnel's CA certificate remains in the trusted set, look for a null `archived_at`; once the certificate is archived, that field holds the time it happened. A `null` in `expires_at` has a different meaning: the certificate has no expiry. The registration time is in `created_at`. All three values use the RFC 3339 datetime format and come from the Anthropic Terraform provider's `anthropic_beta_tunnel_certificate` data source.

```hcl
data "anthropic_beta_tunnel_certificate" "example" {
  certificate_id = "tcrt_..."
  tunnel_id      = "tnl_..."
}

output "archived_at" {
  value = data.anthropic_beta_tunnel_certificate.example.archived_at
}
```